**Can I copy Anthropic's Okta federation example straight into production? It mentions something called DPoP, which I haven't met before.**

DPoP stands for Demonstrating Proof of Possession, and an Okta application can be set to require it. To follow Anthropic's example of Workload Identity Federation with Okta, in which a service app fetches a JWT with `client_credentials` and exchanges it for a short-lived Claude API access token, you might need to disable that requirement on the application.

Don't carry that change into production unexamined. The example shows just one way to configure and authenticate to Okta. Your production configuration and authentication mechanisms should meet your organization's security requirements and follow its guidance and practices, and that includes the decision about DPoP.